While testing a greeting-card app, Rosa sends the same birthday prompt to `claude-haiku-4-5` through the Anthropic API twice and gets two differently worded verses. She files a bug, assuming that the server mixed up its requests.

Variation of this kind comes from how Claude generates text. During generation, an output layer calculates a probability for each possible next word, but Claude doesn't always pick the word with the highest probability. It uses a mix of probability and controlled randomness to create natural, varied responses. If one candidate word scores 30% and another 23%, the second can still be chosen. The chosen word joins the sequence, and the process repeats from there.

Rosa closes the bug and changes her test. Instead of comparing the verse with one fixed string, it checks that the response contains generated text and looks at why generation ended.